A signed URL that has expired can be swapped for a new one pointing to the same file in a Claude API conversation. Normally, on Claude models with preserved thinking, changing an earlier message can invalidate the thinking after it and fail the prefix check. For a file sent by URL, though, the API compares the bytes it fetched. The swap is safe because the file's content is unchanged. Where content behind a URL can change, use a `file_id` or base64 from the first request.